Yusuke Kaji, General Manager of AI for Business at Rakuten, was exploring agents that "coordinate or organize, more like a manager" as of Anthropic's July 2026 article about the company. The aim was to align people and hold the nuance usually lost between team members. Kaji said Rakuten does not see AI agents as future colleagues or competitors but as "systems around us."